**I've got a meeting with a prospective investor coming up and would love a quick brief on them. Does the tearsheet skill in Juniper Square's Claude plugin use just our own records, or outside information as well?**

It uses both. The `investor-tearsheet` skill in the Juniper Square plugin for Claude builds its tearsheet from Juniper Square data plus the organization's public footprint. According to the plugin's marketplace listing, the skill preps a GP (general partner) for a meeting with an LP (limited partner) or a prospect, so your meeting fits. The result is one page long and source-attributed, meaning the information is credited to where it came from, and it is published as a Claude artifact.